**`resumption_token_unusable` always means expired, so I should give up on the token, yes?**

Expiry is one of three causes. With the Resumable Messages beta on the Claude API (header `resumption-2026-10-08`), this 400 `invalid_request_error` code means the resumption token expired, the request falls outside the token's scope, or the API can't use the token.

The scope case is recoverable: send the request again from inside the scope. For the other two, continue without a token. You can retry an earlier resuming request whose token hasn't expired, start the turn again without its blocks, or prepare the turn and ask Claude to continue with a `user` message. A full context window means shortening the conversation and starting again.